**Q: I keep hearing people in my department mention "Claude Science." Is that a new model, or what is it exactly?**

It is an app. Anthropic announced on June 30, 2026 that Claude Science, a new app for research work, was available in beta, and described it as "a workbench for scientists." According to that changelog entry, the app brings together the tools researchers use most, produces auditable artifacts, and runs jobs on the user's own compute. The release was labeled a beta, so the June 30, 2026 date marks the start of beta availability.